**We have a role in our organization and I'd like to know exactly what it's allowed to do. Is there a call for that in Anthropic's TypeScript library?**

Yes. The Anthropic TypeScript SDK has a `permissions` sub-resource under RBAC (role-based access control) roles, in the beta namespace. Give it the ID of the role you are curious about:

```ts
client.beta.organization.rbacRoles.permissions.list(rbacRoleID, { ...params })
// -> BetaRBACRolePermissionsPageCursor
```

This call sends GET /v1/organizations/rbac_roles/{rbac_role_id}/permissions and returns that role's permissions as a `BetaRBACRolePermissionsPageCursor`. It is a separate method from `client.beta.organization.rbacRoles.retrieve(rbacRoleID)`, which fetches the role itself as a `BetaRBACRole`.